Fable and Mythos system cards pair the two Claude families by version. The Claude Fable 5 and Mythos 5 System Card is at https://www.anthropic.com/claude-fable-5-mythos-5-system-card. Version 5.1 of both models is documented in the Claude Fable 5.1 and Mythos 5.1 System Card at https://www.anthropic.com/claude-fable-5-1-mythos-5-1-system-card. For version 5.2, the Claude Fable 5.2 and Mythos 5.2 System Card lives at https://www.anthropic.com/document/claude-fable-5-2-mythos-5-2-system-card, a URL that adds `/document/` to its path.